**The `view` query parameter on memory store endpoints**

`view` is an optional query parameter, of type `BetaManagedAgentsMemoryView`, on the Claude API's beta memory store endpoints. It decides whether a `memory` or `memory_version` object in the response carries its `content`. The default depends on the kind of operation: retrieve operations use `full`, and list, create, and update operations use `basic`. A call to Retrieve a Memory Version that omits `view` is therefore treated as `full`.